Strong developer demand for an open AI ecosystem was something JetBrains, the maker of IntelliJ IDEA and PyCharm, observed after April 2025, as Anthropic's case study of the company reports. April 2025 was the month in which JetBrains released its own first-party coding agent. That agent, which is powered by Claude, is named Junie.